If Claude Code on a CI runner comes up on Sonnet 5.6 when you expected Opus, look at how it authenticates. Sonnet 5.6 is the default model when two conditions hold together: the machine has no saved login, and Claude Code is using a token generated by the `claude setup-token` command.